# How a cross-session message travels in Claude Code

Cross-session messaging lets the Claude in one Claude Code session send a piece of text to the Claude in another of your sessions. It requires v2.1.224 or later on macOS and Linux, including Linux inside WSL 2, and v2.1.234 or later on native Windows. The route a message takes depends on where the target session runs.

A target on the same machine is reached locally. On macOS and Linux the message moves over a socket that belongs to the session, and on native Windows it moves over a per-session named pipe. Anthropic servers are never part of this route.

Targets elsewhere are reached through Anthropic servers. For a session on another of your machines, the message arrives over that machine's Remote Control connection, and opening such a conversation requires Claude Code v2.1.225 or later. For a cloud session, the servers pass the message straight to that session.

Sharing one physical computer does not guarantee that two sessions can talk. A session inside a container cannot reach a session on the host, and the host session cannot reach the one in the container. The same separation holds between a session inside WSL 2 and a native Windows session on that computer. Two sessions placed inside the same container can message each other, and this includes a container on a self-hosted runner.

Claude may send a message without being asked when it sees that another session needs something. If you want to approve its messages before they go beyond the current machine, set `isolatePeerMachines`.